Retesting a Keycloak realm that accepts workload authorization grants from a self-hosted Claude Managed Agents deployment is required in two cases. When a test fails, the administrator fixes that check and then repeats every test, not only the failed one. After any upgrade, the tests are run again, at a time when no agent works. The timing matters because each test change, apart from removing a role from the test agent's user, can stop any agent.